A telehealth company is choosing where to run Claude for its patient intake summarizer, which handles protected health information (PHI). The architect needs to know which platforms Anthropic's HIPAA readiness arrangement reaches. That arrangement lets supported features process PHI under a signed Business Associate Agreement (BAA) and a HIPAA-enabled organization.

Four platforms are candidates. On the Claude API (`api.anthropic.com`), HIPAA readiness applies to the eligible features in Anthropic's feature eligibility table. On Claude Platform on AWS and on Claude Models on Google Cloud (Anthropic managed), it applies to the eligible features that the platform supports, and each has its own requirements and setup to follow. Claude in Microsoft Foundry is an eligible service when the company meets the HIPAA readiness requirements for Microsoft Foundry.

Amazon Bedrock and Claude Models on Google Cloud (Google managed) are partner-operated and not covered; their own compliance documentation applies.